February 5, 2027, is the deadline for two changes in any verifier you maintain yourself for the Access Transparency log (beta, Compliance API). First, the verifier must accept a checkpoint, the log's signed commitment, that has more than one signature line. Second, it must skip a key whose `algorithm` it does not support, and the skip has to happen before it parses that key's `verifier_key` string. Both fields come from the `log_keys` entries of `GET /v1/compliance/transparency_log/keys`.